A data engineer's pipeline has Claude run code that searches the web and boils the hits down to a few figures. The API responses still carry all the raw results, which his script strips out by hand.

The optional `response_inclusion` parameter on the Claude Messages API tools `web_search_20260318` and `web_fetch_20260318` replaces that script. It governs result blocks that a completed `code_execution` call consumed in the same turn. `"full"`, the default, returns the complete content. `"excluded"` drops the nested `server_tool_use` block and its result block entirely.

```json
{
  "type": "web_search_20260318",
  "name": "web_search",
  "response_inclusion": "excluded"
}
```

Some results still come back whole under `"excluded"`. Results from direct calls, and from `code_execution` calls that paused before completing, are always returned in full so that they can be sent back on the next turn. His parser should continue to handle those blocks.